# Decision guide: legal authority in diligence-issue-extraction findings

Anthropic's corporate-legal plugin (in the claude-for-legal repository) includes the diligence-issue-extraction skill, which reviews virtual data room (VDR) documents. It gives Claude rules for three situations involving legal authority.

**A finding cites a statute, regulation, case or regulator action.** Tag the citation by its origin:

- Legal research connector: `[Westlaw]`, `[CourtListener]` or the MCP tool name
- Web search: `[web search — verify]`
- Recall from training data: `[model knowledge — verify]`
- The VDR, deal-team memos or outside-counsel feedback: `[user provided]`

References to documents, such as a VDR path, Bates number or filename, stay in their native form. According to the skill, `verify` citations carry higher fabrication risk and should be checked first. Tags are never stripped or collapsed.

**Someone cites a statute for a proposition that looks wrong.** The citation may come from the user, a deal-team note or a sell-side disclosure. If neither a connected research tool nor the VDR has the text, Claude is told not to invent a description of the statute. It marks the point `[statute unretrieved — verify]`, then retrieves and quotes the text, asks the user to paste it, or flags it for outside counsel. The skill's reasoning is that a confident wrong description of a real statute is worse than "I don't know".

**The configured research tool returns few or no results for a needed legal basis.** The "no silent supplement" rule applies: report what was found and stop, without filling the gap from web search or model knowledge unasked. Claude offers four options: broaden the query, try a different research tool, search the web with results tagged `[web search — verify]`, or flag as unverified and stop. A lawyer decides whether to accept lower-confidence sources.